# `screenshot` and `zoom` in the Claude API computer toolset: a comparison

Two members of the computer toolset in the Claude API beta Messages reference capture an image of the screen. They differ in how much they capture and in what input they take.

| | `screenshot` | `zoom` |
|---|---|---|
| Input type | `BetaComputerScreenshotInput` | `BetaComputerZoomInput` |
| Captures | The screen | One rectangular region |
| Listed input fields | None | `region`, exactly 4 numbers |
| Block type | `BetaComputerScreenshotToolUseBlock` | `BetaComputerZoomToolUseBlock` |

The four numbers in `region` are ordered (x0, y0, x1, y1). They are read in the full-screenshot space, not in physical display pixels, so a rectangle is described as it sits in a full screenshot. After cropping, `zoom` scales the region up to fill the image budget, which makes fine details legible.

A call to either tool appears as a tool use block with the same outer shape. The block has `type: "tool_use"`, an `id` string, an `input` specific to the tool, a `name` equal to the member tool's name, `toolset_name: "computer"`, and an optional `caller`. The `caller` records which party invoked the call: the model directly, or a server tool on its behalf.

```json
{
  "type": "tool_use",
  "id": "example_1",
  "name": "screenshot",
  "toolset_name": "computer",
  "input": {}
}
```

```json
{
  "type": "tool_use",
  "id": "example_2",
  "name": "zoom",
  "toolset_name": "computer",
  "input": { "region": [100, 200, 500, 350] }
}
```

Apart from the `id`, the two blocks differ only in `name` and `input`.